**Decision guide: which Lena capability fits the task?**

Lena by Extuitive is a Claude marketplace plugin for paid social advertising on Meta (Facebook and Instagram). The situations below are matched to capabilities that its listing describes.

**The files are with someone else.** Send a one-time upload link. These links are meant for clients and production partners, and what they upload lands in your shared library and ad account, ready to publish.

**You already hold the files.** Upload the assets directly. They reach the same shared library and ad account.

**One creative was produced in several shapes.** Group it. Lena can put multiple aspect ratios of the same creative into one ad.

**You want to size an audience.** Lena searches targeting and estimates reach, and it can create custom audiences.

**You are ready to build.** Ask for the Meta objects you need. Lena creates campaigns, ad sets, ads and ad creatives.

**You need to know what a video contains.** For any video, Lena reports its spoken and on-screen hook, transcript and overlay text. It also gives the CTA (call to action), offer, message angle, awareness stage, proof types and pacing.

**You want to know which kinds of video win.** Connect those video attributes to performance. According to the listing, this shows which hooks, formats and angles win.